**Q: Can I keep the system prompt fixed across resumed sessions for better caching? And what if I'm still tweaking my `append` text?**

The `snapshot` field covers both cases. Version 0.2.153 of the Claude Agent SDK for Python added it to `SystemPromptPreset` and also introduced a new typed dict, `SystemPromptCustom`. It requires CLI 2.1.257 or later.

With `snapshot` set to True, the session holds on to the system prompt recorded on its first request, which improves prompt-caching behavior across resumed sessions. With False, the prompt is rebuilt on every request. Choose False while you iterate on `append` text, and True when you want the recorded prompt kept.